**Decision guide: what DoorDash's CTO asked of leaders adopting coding agents**

Andy Fang, co-founder and CTO of DoorDash, explained his approach to Boris Cherny in Anthropic's Office Hours Q&A. Anthropic's introduction summarized the conversation as covering tokens for everyone to experiment with, projects landing in 3 to 5x less time, and the reasons that leaders have to play with the tools themselves. The choices below follow Fang's account.

**If a leader doubts what the tools can do:** Fang's answer was direct use. He said that the latest models had reached an inflection point in their ability to figure things out, and that this is very hard to believe until one forces oneself to play with it.

**If the choice is between a prototype and production:** Fang chose production. He set a goal for every DoorDash engineering manager to ship production code personally. A prototype did not count, since one can be shipped fairly easily on a local setup. Managers were to go through all the hoops at DoorDash to get something merged. He expected two lessons from this: a view of what the models are capable of, and a view of what blocks engineers or keeps them from moving as fast as they could.

**If the question is what to tell staff:** Fang said that the message which landed was one of investment. DoorDash would supply token budgets and tools so that people could explore coding agents and get them working well. Asked whether every manager was on board, he said that DoorDash was not perfect by any means but was getting people along the curve.